The file `waypoints/research_summary.md` holds a formatted markdown summary of research on a device or drug. Its content is drawn from two JSON inputs: the research findings in `waypoints/01_clinical_research_summary.json` and the intervention details in `waypoints/intervention_metadata.json`. Claude is instructed to write it only after Step 1, the research step, has succeeded. It is the deliverable of Research Only mode in the clinical-trial-protocol skill, which Anthropic publishes in the anthropics/healthcare repository on GitHub.